**`default_config.enabled` on the agent toolset**

`default_config.enabled` sets whether the built-in tools of a Claude Managed Agents (beta) agent start on or off. The field belongs to the `agent_toolset_20260401` entry in `tools`. Left alone, the toolset enables all eight built-in tools. Setting the field to `false` reverses that, and the agent then has only the tools named and enabled in `configs`. Java and PHP spell the field `defaultConfig.enabled`, and C# and Go spell it `DefaultConfig.Enabled`. This Python entry leaves an agent with `grep` alone:

```python
{
    "type": "agent_toolset_20260401",
    "default_config": {"enabled": False},
    "configs": [{"name": "grep", "enabled": True}],
}
```